**So the "Student's assessment" part of an internal status is supposed to be my own thinking, not whatever the draft says?**

Correct. The internal template in the `status` skill of Anthropic's legal-clinic plugin (anthropics/claude-for-legal) ends with this note:

```markdown
[AI-ASSISTED DRAFT — student should revise the assessment section especially;
that's your thinking, not a summary of notes]
```

"Student's assessment" is the part of the briefing to the supervising professor where your reasoning should show: how the case is going, its strengths, your concerns and your strategic questions. A restatement of the case notes does not meet that purpose, so plan to rework that part more than any other.